**Q: By the third round of my Claude agent, what exactly is in the request? Only the latest tool output?**

It holds much more than that, provided you append to one `messages` list. In an agentic loop (a `while` loop that runs tools and returns their results until Claude stops asking), every Messages API request then includes the complete prior context: the user's original request, each earlier reply from Claude, and all tool results so far.

After two tool rounds, the third request's list looks like this:

1. user: the original request
2. assistant: the first reply, with its `tool_use` content
3. user: the first `tool_result` content
4. assistant: the second reply
5. user: the second `tool_result` content

In Python, you start the list with the user's message, call `messages.append(...)` twice per round, and pass `messages=messages` to `client.messages.create` every time.